**How do I stream in Python and still get a backup model on refusals?**

*I'm new to the Claude API. I'd like text to appear as it's generated, and I'd also like another model to step in if the first refuses. What does the call look like?*

Use server-side fallback, a beta feature that retries a refused request on another model inside one API call. In the Python SDK, call `client.beta.messages.create` with `fallbacks="default"`, the beta header in `betas`, and `stream=True`, then loop over the events:

```python
client = anthropic.Anthropic()

stream = client.beta.messages.create(
    model="claude-opus-5-6",
    max_tokens=1024,
    fallbacks="default",
    messages=[{"role": "user", "content": "How do I prevent buffer overflows in C?"}],
    betas=["server-side-fallback-2026-07-01"],
    stream=True,
)

for event in stream:
    if event.type == "content_block_delta" and event.delta.type == "text_delta":
        print(event.delta.text, end="", flush=True)
```

The beta runs on the Claude API and on Claude Models on Google Cloud (Anthropic managed).